**Why the bad character has no name**

Samir, a QA tester, pasted a token into an environment variable twice this month with a stray character attached. The first time, Claude Code told him the value held a zero-width space. This time it says only `a non-ASCII character`, and he wonders whether the message is cut short.

It is complete. Claude Code stops a request when a header value contains a character that HTTP headers can't carry, and it describes the problem in the error. That description names the offending character only when it is a well-known invisible or typographic one, such as a byte-order mark, a zero-width space, or a curly quote. Anything else is reported as `a non-ASCII character`.

The fix is the same either way. Samir re-sets the variable that the message names and retypes the characters around the reported position, which counts from one.